**I want to trim the token cost of my Claude agent's tool calls. Which parts come from my side rather than from the API's built-in prompt?**

Three sources add tokens to a Claude API tool use request beyond the system prompt that the API inserts automatically to enable tools:

- The `tools` parameter, which holds tool names, descriptions and schemas.
- `tool_use` content blocks, meaning Claude's calls, which count in both requests and responses.
- `tool_result` content blocks, meaning the output that your code sends back, which count in requests.

The per-model system prompt counts exclude all three. The 354 tokens listed for Claude Sonnet 5 with `tool_choice` of `auto` or `none` cover only the automatic prompt, so definitions, calls and results come on top of that number.